**How do I uninstall Claude Duet for Mac, and will I lose my chats?**

Your chats are safe, since they stay in your Claude account after the app is gone. Removing it takes three steps, in this order:

1. Log out of each account.
2. Quit the app.
3. Move the app from Applications to the Trash.

If you're signed in to more than one account, log out of all of them before quitting. Claude Duet for Mac uses the same account as Claude Duet on your phone and the web, so the chats remain available there, including at claude.ai/duet.